**Existing MCP implementations and the validation error change**

A developer with a working Model Context Protocol (MCP) implementation may wonder whether routing validation failures to tool results breaks it. Both existing reporting mechanisms keep their types and formats: JSON-RPC errors (Protocol Errors) and results flagged `isError: true` (Tool Execution Errors). What shifts is the category used for tool argument validation failures, and this is described as an improvement that does not break existing implementations. The proposal making these commitments is SEP-1303, which was created 2025-08-05, holds Final status, and does not cover protocol changes made after finalization.